`sampling/createMessage`, the Model Context Protocol (MCP) request by which a server asks the client to sample an LLM, comes with a human-in-the-loop expectation. The client should inform the user before sampling begins. That notice lets the user inspect what the server is requesting and decide whether to approve it. This guidance is part of the `CreateMessageRequest` definition in protocol version 2026-07-28, the same version that deprecates sampling under SEP-2577.